# Reading a Claude API Call Line by Line: French Replies to English Questions

The following Python SDK program asks a question in English and instructs Claude Opus 5.6 to answer in French.

```python
import anthropic

client = anthropic.Anthropic()

message = client.messages.create(
    model="claude-opus-5-6",
    max_tokens=1024,
    system="Always respond in French, regardless of the language the user writes in.",
    messages=[{"role": "user", "content": "How do I reset my password?"}],
)

print(message.content)
```

**`model="claude-opus-5-6"`** selects Claude Opus 5.6, but nothing about the technique depends on that choice. Multilingual support works on every model, and Claude is especially strong at zero-shot tasks across languages, meaning tasks given without worked examples.

**`system=...`** does the language work. Were it removed, Claude would infer the reply language from the conversation. Production code should state the language instead, and the system prompt is the most reliable home for that statement because it holds steady from one turn to the next. The clause after the comma covers users who write in some other language.

**`messages=[...]`** carries the English question. This prompt leaves the input language open. An application that knows it in advance should say so: Claude can detect the target language automatically, yet reliability improves when both the input and output languages are spelled out.

**`print(message.content)`** shows the content of the reply.

The call contains no parameter that turns languages on, because multilingual support is always on in the Messages API. Its status is stable on the Claude API, Amazon Bedrock, Amazon Bedrock (bedrock-runtime), Claude Platform on AWS, Claude Models on Google Cloud (both the Anthropic managed and Google managed offerings) and Microsoft Foundry.